Claude Opus 5.6 has a caveat for mid-conversation system messages, the `role: "system"` entries in the Claude API's `messages[]` that carry operator instructions. If one follows tool results and does not name its source, Claude Opus 5.6 might ignore it. The remedy is an opening line in the application's own text that says where the text came from:

```json
{"role": "system", "content": "This app received the following while you were working. ..."}
```

The instruction or update then follows that line. The platform must also support these messages.